Gustavo's farm-records plugin lives in a folder called `My Tools/Crop-Log`. In the submission form he types the path from memory as `my tools/crop-log`, selects **Validate**, and sees only **Couldn’t validate that repository**.

Two rules of the Claude plugin directory are broken here, and either one stops validation before the developer portal produces a report. First, each folder on the path to the plugin may use only letters, digits, dots, hyphens, and underscores, so the space in `My Tools` isn't allowed. Second, the plugin path has to be entered with the same capitalization that the repository uses.

He renames the parent folder and pushes, so the path becomes:

```
My_Tools/Crop-Log
```

He then enters it exactly that way on the **Source** step, capital letters included, and runs validation again.